An online furniture shop generates product blurbs from a Go job. The developer prints the whole reply with `%+v` and gets a dump of struct fields, when all the catalog needs is the wording.

With the Anthropic Go SDK, the message returned by `client.Messages.New` holds its content as a list of blocks in `message.Content`. Blocks come in several kinds, and `.AsAny()` converts one to its concrete type. A type assertion extracts the text:

```go
for _, block := range message.Content {
	if textBlock, ok := block.AsAny().(anthropic.TextBlock); ok {
		fmt.Println(textBlock.Text)
	}
}
```

If the shop later gives Claude tools, replies can also contain tool requests. A type switch then tells the kinds apart:

```go
switch block := block.AsAny().(type) {
case anthropic.TextBlock:
	println(block.Text)
case anthropic.ToolUseBlock:
	println(block.Name)
}
```